Reviewing who can reach a new project area in the Claude Console, Dmitri spots two people he never added: the head of platform and the finance controller. He assumes it is a mistake and sets out to take them off.

Their access is automatic. The project area is a Workspace, a space that separates API resources by use case, and two organization roles carry permissions on every Workspace. The head of platform is an Organization Admin, and Organization Admins are automatically added as Workspace Admin to each Workspace. The controller holds the Organization Billing role, which automatically grants the ability to see cost, usage and limit values for all Workspaces. A Billing role holder can be upgraded to the Organization Admin role.

Dmitri cannot take either person off, because organization members with Admin or Billing roles cannot be removed from Workspaces.